**Can Claude see a private Teams channel or SharePoint site that I can't?**

No. Content that's closed to you in Microsoft 365 is closed to Claude as well. A private Teams channel you haven't joined, or a SharePoint site you lack access to, stays out of reach when you ask Claude about it. This follows from how the Microsoft 365 connector works: it mirrors your own Microsoft 365 permissions. With a work or school account, Claude can search a private channel when you're a member of it.